**When the tutorial weather server cannot resolve a location**

Coordinates that fall outside the United States, trouble at the National Weather Service (NWS) API, and rate limiting can each break a request to the weather server built in the MCP (Model Context Protocol) server tutorial. Each cause has a matching remedy. Confirm that the latitude and longitude are in the US, look at the NWS API status page for service problems, and space requests out with a short delay. The message that usually points to these situations reads "Failed to retrieve grid point data".